**Q: Did the privacy-legal quick start. Config is full of `[DEFAULT]`. Why, and how do I change one part?**

That is the intended result. On the quick start path, the cold-start-interview skill of privacy-legal (anthropics/claude-for-legal) tells Claude to ask only Part 0, which covers role, practice setting and integrations, plus your regulatory footprint. Everything else is written with `[DEFAULT]` markers, including DPA (data processing agreement) positions, DSAR (data subject access request) timing and PIA (privacy impact assessment) thresholds. The skill's closing message says that when a skill's output feels off, the cause is usually a default you should tune.

To run the whole interview:

```
/privacy-legal:cold-start-interview --full
```

To redo a single part:

```
/privacy-legal:cold-start-interview --redo <section>
```